An agent built on LangChain, Vercel AI SDK, LiveKit Agents or OpenAI Agents SDK can be given AgentMail tools through the TypeScript or Python AgentMail Toolkit, and MCP adapters are a listed use as well. Adding these tools to an agent framework is what the `agentmail-toolkit` component does. It is part of the AgentMail plugin in the Claude marketplace.